A 503 or a 429 from the Compliance API's Delete project endpoint normally leads to another attempt, but one signal overrides that. For a Claude Enterprise project in the new projects experience, a client should inspect the response headers before acting on the status code, because the instruction to stop is checked ahead of the 5xx and 429 rules. If the failed response includes `x-should-retry: false`, the client does not send the call again.